A new client phones a consultancy on Friday and asks the delivery lead to start looking at their servers that afternoon, with paperwork to follow next week. The consultancy offers a Managed Service approved through Anthropic's Cyber Verification Program.

The Anthropic Cyber Defender Program Requirements (version 1.0, effective November 16, 2026) put the paperwork first. Before any engagement, the consultancy verifies the identity and legitimacy of the approved End Customer and holds written client authorization for the systems in scope. A verbal go-ahead does not satisfy this.

Each engagement also documents three things: the Approved End Customer, the authorized scope and the dates. That record must be available to Anthropic on request. Model use outside a registered engagement, or for explicit internal security efforts, is treated as out-of-scope traffic. An early start before registration would therefore count as out of scope.